**Quick checklist request: which limits do thinking tokens touch on the Claude API?**

Three limits, plus your bill:

- **`max_tokens`:** thinking tokens are a subset of this parameter, not an extra allowance on top of it.
- **Context window:** they count toward the limit along with all other input and output tokens.
- **Rate limits:** they count here as well.
- **Billing:** they are charged as output tokens.

Expect the quantity to move if you use adaptive thinking, the mode in which Claude determines its thinking allocation dynamically. Thinking token usage then varies from request to request, so a single fixed figure won't describe it.